**Understanding PDF support on Claude Platform**

PDF support is the Claude API feature that lets a developer hand Claude a PDF and ask questions about what it contains. The questions can cover any of the document's text, pictures, charts, and tables. Four jobs are typical: analyzing financial reports along with their charts and tables, pulling key information out of legal documents, assisting with the translation of a document, and turning a document's information into a structured format.

The feature is stable, and every active Claude model can process PDFs. It is also eligible for zero data retention (ZDR), although restrictions apply to Covered Models.

Claude's vision capabilities do the underlying work, and each page of the PDF is processed as an image. One consequence is that the limitations and considerations that govern other vision tasks with Claude carry over to PDFs as well. A team that has planned around those limits for image inputs should apply the same planning to PDF inputs.

No special kind of PDF is needed. Any standard PDF works, provided that it carries neither a password nor encryption.

In the Messages API, the PDF travels inside a `document` content block, which is one item in the `content` of a message. The block's source takes one of three forms: a URL, base64-encoded data, or a `file_id` that identifies a file uploaded through the Files API. Which of these forms a request may use depends on the platform that serves it.